**Questions and Answers on Claude for Financial Advisors**

*What is Claude for Financial Advisors, and what is it for?*
It is Anthropic's offering for financial advisory teams. Anthropic says Claude works across the systems such a team runs on, so that time goes to clients and financial advice instead of admin.

*What has Schwab said about working with Anthropic?*
In a statement on the product's page, Schwab says the collaboration reflects its commitment to helping registered investment advisors (RIAs) use innovation within the tools they already use. Schwab says this makes it easier for RIAs to serve clients and scale their practices.

*What does BlackRock say it contributes?*
BlackRock names portfolio intelligence and asset allocation expertise. Quoted on the same page, it describes its work with Anthropic as a step toward bringing both to more advisors by making its institutional-quality portfolio analytics more accessible. BlackRock ties this to advisors scaling their business, building better portfolios and giving more time to client relationships.

*Does any partner discuss client context beyond account data?*
Zocks does. Its CEO and Co-founder, Mark Gilbert, said: "Good financial advice depends on knowing what's going on in a client’s life, not just what's in their accounts." He described the expanded collaboration between Claude and Zocks as joining data and personal client context that had been fragmented across sources and systems, so that tasks and analysis through Claude rest on a more complete understanding of the client. Gilbert added that enterprise firms gain flexibility to build AI workflows around the way their advisors actually work.